"If our receiver is down, Anthropic will queue the alerts until morning, right?" asks a developer at a meal-planning app whose small server restarts nightly and sometimes hangs.

It won't. Organization webhooks, a Claude API beta that sends events about your organization to a registered URL, have a short retry period. After a failed delivery, Anthropic tries again a few times over the next few minutes. Once every attempt has failed, the event is dropped, and Anthropic doesn't tell you. A brief outage can therefore lose events.

An attempt fails when the endpoint doesn't return a `2xx` status within 5 seconds. After each hang, the developer should confirm that the endpoint's `state` is `enabled`, then check the resources directly: validate the encryption keys, and read `status.healthy` on the storage buckets.